**Q: I already use the QuickDesign CLI. If I add the MCP connector too, I assume I end up with a second account and a separate credit balance?**

No. According to the quickdesign skill's MCP reference in the anthropics/claude-plugins-community repository, both routes share one identity and one credit pool. The CLI path (the local `quickdesign` binary) and the MCP path (the remote server at `https://app.quickdesign.io/api/mcp`) hit the same BFF, the backend that both paths call. They also surface mostly the same tools. The word "mostly" matters, because the two tool sets are not identical: paid generation is currently available only through the CLI. The reference says that a user doesn't have to pick one path and can connect both at once.